Building a generative AI application takes capabilities beyond the model itself, especially when the application should be built with security, privacy, and responsible AI. Amazon Bedrock covers both parts of that job. It gives access to foundation models from leading AI companies like Anthropic, and it pairs them with a wide range of capabilities needed to construct applications on top of those models.